**`Federation.Rules.List` and `Federation.Rules.Archive` (Anthropic Go SDK)**

`client.Organization.Federation.Rules.List`, part of the Anthropic Go SDK, accepts an `anthropic.OrganizationFederationRuleListParams` query, calls GET /v1/organizations/federation_rules, and returns `*pagination.PageCursor[anthropic.FederationRule]`. `client.Organization.Federation.Rules.Archive` needs only a context and a federation rule ID. It calls POST /v1/organizations/federation_rules/{federation_rule_id}/archive and gives back a `*anthropic.FederationRule`.

```go
client.Organization.Federation.Rules.List(ctx context.Context, query anthropic.OrganizationFederationRuleListParams) (*pagination.PageCursor[anthropic.FederationRule], error)
client.Organization.Federation.Rules.Archive(ctx context.Context, federationRuleID string) (*anthropic.FederationRule, error)
```